Department heads at a retailer want an overview of how teams use Claude, and one asks whether it will show who ran each session. Sofia, the administrator, checks the Claude Compliance API with `GET /v1/compliance/organizations/{organization_id}/settings`.

`smart_reports_enabled` reports whether Smart Reports, which show how the organization uses Claude, are on. `smart_reports_attribution_enabled` ("Allow attribution to individual org members") reports whether those reports can show which member ran a session.

The attribution value needs careful reading. Even when it is false, a name can appear in a report. It can be true while Smart Reports are off, because it also applies to earlier reports. It can also be omitted when the API key was not created in the requested organization, and its absence does not mean it is off.